The MCP Scientific Computing Interest Group discusses how the Model Context Protocol (MCP) should relate to established scientific domain formats, vocabularies and ontologies rather than re-inventing them. Defining scientific data formats or vocabularies is out of scope. Unit systems, file formats and domain ontologies are maintained by existing standards bodies and communities, so the group considers how MCP interoperates with them and not how they should be designed.